**Worked example: planning a first self-hosted Managed Agents setup**

A platform team has an on-premise data center, and all of its model traffic has to pass through its own model gateway. It wants Claude to work as an autonomous agent with Claude Managed Agents, where an application defines an agent, opens a session, and trades events with the agent during its work. The team has never used Anthropic's hosted service, and it doesn't have to before self-hosting.

**Picking the option.** Managed Agents has two hostable parts: sandboxes, the isolated workspaces where tools run commands and handle files, and the service, made up of the API, agent loop, and storage. Hosting only the sandboxes leaves the model at Anthropic. The gateway requirement therefore points to self-hosted Managed Agents, as would a need for Amazon Bedrock, Claude Models on Google Cloud (Google managed), or Microsoft Foundry, or a need to store agents, sessions, and history in-house.

**Getting access.** The team contacts its Anthropic account team. A cloud account would have qualified as infrastructure just as the data center does.

**Choosing tools for each role.**

- Developers write applications and scripts with the SDK or the `ant` CLI. Both work because the team's server exposes the same API as the hosted service, though some features are hosted-only.
- Operators use `cma-server-admin` to create environments and environment keys. It runs on their Apple silicon Macs, and also on x86-64 or Arm Linux.
- Colleagues who prefer a browser open the console at the server's address, sign in through the team's identity provider, then create agents and run sessions.